Setting up Claude Models on Google Cloud (Google managed) involves one service and one family of roles. Enable the Agent Platform API, `aiplatform.googleapis.com`, on your Google Cloud project, and grant access with Agent Platform IAM roles. Management happens in the Google Cloud console, which lists this offering as Claude models in Model Garden.